**The same text under two organizations**

A data engineer at a holding company pulls members' saved Claude instructions from two Enterprise organizations and merges the results. A consultant named Kofi belongs to both, and his rows match word for word. The engineer suspects that her merge step copied one row over the other.

Her script is fine. The Claude Compliance API's beta endpoint `GET /v1/compliance/organizations/{org_uuid}/user_preferences` returns two texts for each member: "Instructions for Claude" and the "Global instructions" for Cowork, Claude's desktop agent. Both settings live at the account level, not the organization level. The endpoint therefore returns the same text under every Enterprise organization the member belongs to.

Kofi's two rows are expected to be identical. The engineer can keep one copy of his text per account instead of treating each organization's result as a separate setting.